**Does the `anthropic` package for Python have a verbose mode, or am I stuck adding print statements around every call?**

It has built-in logging, and an environment variable switches it on. Set `ANTHROPIC_LOG` to `debug` or to `info` in the environment where your program runs:

```bash
export ANTHROPIC_LOG=debug
```

With that variable set, the Anthropic Python SDK emits its log output through `logging`, the module in Python's standard library. You don't need to edit the code that builds the client or the code that calls the Claude API. To use the other level, write `ANTHROPIC_LOG=info` in place of `ANTHROPIC_LOG=debug`.